**I've been treating `not_evaluated` as "this control is irrelevant to us." Is that safe?**

No. In the Compliance API security posture response (`GET /v1/compliance/organizations/{organization_id}/security_posture`), a control that is irrelevant to your organization has the status `not_applicable`. The status `not_evaluated` reports a read problem: either the setting behind the control couldn't be read, or a different setting that determines whether the control applies couldn't be read.

So the control may well apply to you, and the response just can't say how it stands. While the status is `not_evaluated`, both `current_value` and `attestation` are null, and controls that could not be read fall under the unrated `descriptive` rating.